**Operator checklist: two `cma-server` commands that verify a deployment**

The `cma-server` binary of self-hosted Claude Managed Agents includes one check for the secret manager that holds vault credential secrets and another for the MCP gateway that receives agent tokens. An agent token is a short-lived JWT that the server signs to name an agent.

**Secret manager: `validate-store`**

- [ ] Run it ahead of the first start, and again whenever an access policy changes.
- [ ] Run it in the place where the server runs, with the server's environment. For Docker Compose, that place is the server's container:

  ```bash
  docker compose exec cma-server /opt/cma-server/bin/linux_amd64/cma-server validate-store -config /etc/cma-server/config.yaml
  ```

  On Arm, the path has `linux_arm64` where this one has `linux_amd64`. On a host, use `./cma-server validate-store -config /etc/cma-server/config.yaml`. On Kubernetes, run the command as a Job under the server's service account.
- [ ] Expect a last line that says `pass` and exit code `0`. That result means that a test secret under the configured prefix was created, read, and deleted, with the server never started.
- [ ] With Azure Key Vault, run the check against your own key vault before you depend on it.

**MCP gateway: `check-gateway`**

- [ ] Decide which header to test, because a run covers only one. The default is `Authorization`. The flag `-agent-token-header` switches the run to `Agent-Identity-Token`.
- [ ] Find out whether the receiver needs a vault credential to list tools. The command never sends one, so it fails every time against such a receiver. Use a session for that test.
- [ ] Ask the receiver's owner whether it rejects a vault credential that arrives without an agent token. The command doesn't show this, and a session doesn't either.